**As the IT admin, can I decide who gets the Claude add-ins for Office from the Microsoft side, or is it all handled in Claude's settings?**

You can do it from the Microsoft side. The Microsoft 365 Admin Center lets admins manage member access to Claude for Excel, Claude for PowerPoint, Claude for Word, and Claude for Outlook. That governs access to the add-ins themselves. A different control covers whether Claude may coordinate between the apps, reading from one and editing another: Team and Enterprise organization owners set it in Claude under Organization settings, Products, Office Agents, with the "Let Claude work across apps" toggle.